**Content capture and scheduled tasks in the cloud**

Saving the Content capture checkboxes, which set the content in Cowork's OpenTelemetry events (Team and Enterprise plans), also applies to existing scheduled tasks in the cloud. The save takes hold from the next run that starts its own session. If a user continues an earlier run's session, new events can carry content that was selected after that run. With **Full model API traffic** selected, those events can also carry the session's earlier prompts, responses, tool inputs, and tool results. The checkboxes aren't available to every organization yet.